AWS CloudTrail is where use of a key shows up after you set up customer-managed encryption keys (CMEK) on Claude Platform on AWS. It records the calls to your AWS KMS key once the key attached to a workspace takes effect. The Claude Console's **Workspace settings updated.** message is what you see on attaching, while the CloudTrail records are tied to the key taking effect.